A solo practitioner has just installed a legal drafting plugin and wants a copyright removal notice ready by lunch. She has not yet told the plugin anything about her practice.

The `/ip-legal:takedown` skill, from the ip-legal plugin in Anthropic's anthropics/claude-for-legal repository, will not draft yet. Its first instruction tells Claude to load the practice profile at `~/.claude/plugins/config/claude-for-legal/ip-legal/CLAUDE.md`. If that file does not exist, or still contains `[PLACEHOLDER]` markers, Claude is to stop and say: "This plugin needs setup before it can give you useful output. Run `/ip-legal:cold-start-interview` — the takedown skill depends on your approval matrix and practice profile."

The cold-start interview is what writes the profile, so she runs it first and then returns to her notice:

```
/ip-legal:cold-start-interview
/ip-legal:takedown --send
```